`anthropic.Int` is the Claude Go SDK helper used to fill in `Limit` when listing Message Batches, which are Messages API requests submitted for asynchronous processing. `Limit` belongs to `anthropic.MessageBatchListParams`, the params struct accepted by `client.Messages.Batches.ListAutoPaging`. A value of 20 is therefore written `Limit: anthropic.Int(20)`, with the number wrapped in the helper call.

```go
params := anthropic.MessageBatchListParams{Limit: anthropic.Int(20)}
iter := client.Messages.Batches.ListAutoPaging(ctx, params)
```